Priya maintains a nightly job at a translation agency. It sends Claude a large group of requests and collects the answers afterward. She is writing the failure handler for the collection step and wants to know which specific failures to name in it.

Her collection step is the Claude API endpoint Retrieve Message Batch results, `GET /v1/messages/batches/{message_batch_id}/results`, which streams the outcome of each request in a Message Batch as one line of a `.jsonl` file. Three error codes are listed for this endpoint, and each arrives with HTTP status 400:

- `claude_code_key_creator_not_member`
- `cmek_key_disabled`
- `organization_on_hold`

Because all three share status 400, the status alone cannot tell them apart. Priya's handler reads `error.details.error_code` from the response body and branches on that value. She also keeps a fallback branch, since the endpoint can return the Claude API's general HTTP errors too.